**I plan to autoscale Claude Code self-hosted runners with KEDA on `queue_pending_sessions`, since that's the queue depth. Good?**

Pick a different series. For queue-depth scaling, feed `claude_code_self_hosted_orchestrator_pool_pending_sessions` into your HPA or KEDA scaler. It is the total number of sessions waiting on a runner, while `queue_pending_sessions` covers only spawn requests claimable right now. For capacity scaling, use the ratio of the runner's `active_sessions` to `capacity`.

Gate the query per instance with this filter, so that a disconnected orchestrator replica's stale value doesn't feed the scaler:

```
claude_code_self_hosted_orchestrator_connected == 1
```

With every replica disconnected, the gated query returns no data, so set `ignoreNullValues: "false"` on the KEDA ScaledObject. Runners execute cloud sessions, and the optional orchestrator starts runners as sessions queue. Self-hosted environments are in public beta on Team and Enterprise plans.